**Restrict to your organization** (Team plans) and **Restrict to roles with Claude Tag access** (Enterprise plans) are the Claude Tag settings that limit who can use Claude in Slack, and each one governs direct messages (DMs) as well as channels. On a Team plan the test is a Claude account in the organization, applied outside Slack Connect channels. On an Enterprise plan the test is a role with the **Claude Tag in Slack** capability. Either test also decides who can use Claude in a DM.